No undo exists for taking an agent out of service in Claude Managed Agents (beta). Once it has been done, the agent's configuration is read-only and the agent is off limits to any new session, with no unarchive operation to bring it back. Existing sessions that already use the agent keep going. The operation with these permanent consequences is ArchiveAgent:

```
POST /v1/agents/{agent_id}/archive
```